**Q: What's the difference between the UNCERTAIN and VERIFY tags in Claude for Law School Clinics? They look like two ways of saying the same thing.**

They signal different situations in the Claude for Law School Clinics plugin from Anthropic's claude-for-legal repository. `[UNCERTAIN: specific reason]` means the skill is genuinely unsure of the call, for instance because of a minority rule, a debatable issue, or a jurisdiction the skill doesn't know well. It appears in memo, intake, status and draft. `[VERIFY: claim — check source]` marks a claim stated as likely but not verified, such as a citation, a local rule format or a rule statement. The student must confirm that claim before relying on it. This second marker is used heavily in research-start, draft, status and memo.